**Design note: a tool call counter as a Claude Code mod**

*Goal.* Show a running count of Claude's tool calls while Claude Code works.

*Why a mod.* A mod is the plugin type for adding a feature of your own to Claude Code, whether a pane, a command, or a tool call rule. A pane charting context fullness after each request is one such feature, and this counter is a smaller relative of it.

*How the pieces fit.* A mod consists of JavaScript or TypeScript event handlers, called hooks. Claude Code invokes a hook when its event occurs, and the hook may watch the event, change it, or take it over. The counter needs two events:

- **A tool call.** The first hook only watches, adding one to a count.
- **Part of the interface being drawn.** The second hook displays the count beside the spinner.

*Sharing state.* All the hooks in a mod share the variables in its file, so whatever one hook records, another can show. A single count variable in the file connects the two hooks.

*Display options.* Placing the number beside the spinner uses a mod's ability to replace or restyle parts Claude Code draws itself; a tool call's row is another such part. A mod can also draw its own interface, either a pane beside the transcript or a band above the prompt, with tabs, buttons, and text fields. That route would suit a later version that needs controls.